**Post-incident review: the nightly summary job that had no terminal**

*Background.* A team runs a Claude Managed Agents session every night from CI, using the `beta:` commands of Anthropic's `ant` CLI. The agent and environment are files synced with `ant apply`, which records their IDs in `claude-lock.json`.

*First fault.* The job looked up the agent under the key `agents/summarizer.md`. Keys under `resources` match the path as the `ant apply` plan prints it, and the plan showed `./agents/summarizer.md`. The corrected lookups read the `id` field under the exact keys:

```sh
AGENT_ID=$(jq -r '.resources["./agents/summarizer.md"].id' claude-lock.json)
ENV_ID=$(jq -r '.resources["./environments/cloud.yaml"].id' claude-lock.json)
```

*Second fault.* An engineer had tested by hand with `ant beta:sessions connect` and copied that command into the job. Apart from its `--web` mode, `connect` needs an interactive terminal, which the CI runner lacks. Scripts are meant to use `ant beta:sessions:events send` and `ant beta:sessions:events stream`. With the session ID in `$SID`, the message is now sent like this:

```sh
ant beta:sessions:events send --session-id "$SID" \
  --event '{type: user.message, content: [{type: text, text: "Summarize X"}]}'
```

*Third fault.* A draft fix opened the stream after this send. A stream carries only events emitted once it is open, so early events can be missed. Live watching requires opening the stream before sending.

*Added step.* To put the session's text in the job log, the last step lists the events and pulls the text of each event's first content block with a GJSON path:

```sh
ant beta:sessions:events list --session-id "$SID" --transform 'content.0.text' -r --format json
```